**"Met", "Not met", "Can't tell yet": rating a funder's requirements**

Knowing whether a nonprofit qualifies for a grant is useful before work on the application begins. Given the funder's request for proposals and documents about the organization, Claude goes through the requirements and assigns each one of three ratings: "Met", "Not met", or "Can't tell yet". The third rating needs a follow-up, in which the user supplies the missing information and requests another check. This fit check comes from the `/funder-and-grant-research` skill in Claude for Nonprofits, in Claude Cowork.